A travel agency's booking assistant has two tools. One is a home-made custom tool that pings a supervisor with "OK to cancel this trip?", and the other cancels the trip. The developer tells the agent to use them in that order and considers cancellations protected.

With async tools in Claude Managed Agents (beta, header `managed-agents-2026-04-01`), the agent calls tools from scripts, and a custom tool that asks a person for approval doesn't stop the agent's other work. The cancellation can run while the supervisor's ping is still unanswered.

The approval belongs on the action itself, and there are two ways to put it there. One is to set the `always_ask` permission policy on the tool that performs the cancellation. The other is to check the supervisor's approval inside the agency's own code that cancels the trip.